Rotating the Claude API secret for a parking-garage operator's nightly occupancy report is a chore that keeps slipping. The job runs unattended in an environment that already has an identity provider, yet it still carries a long-lived string created years ago.

That string is a legacy workspace key, a Developer API key that acts as no one and keeps working after its creators leave. The team planned to create a fresh key and paste it in, but Claude Platform has a better match for this case. A workload with an identity provider should move to Workload Identity Federation, which needs no long-lived key.

The condition matters. The advice changes for code that a developer runs on their own computer, which should use CLI sign-in. Code that is neither of these, such as a server with no identity provider, takes a personal or service account key.